A passing test of a request hook for the self-hosted Agent Proxy in Claude Code ends in one of three exit codes, reached well inside the hook's timeout: 0 (pass), 2 (block), or 3 (respond). With code 3, the hook's output has to be a full HTTP response. A request hook is the executable the proxy runs before Anthropic checks a request, and it is tested by piping a sample request into it. To read the resulting code, type `echo $?` immediately afterward.